# Questions and answers: paying Anthropic for Claude API usage after a decline

**My card was declined when I paid for my Claude API account. What usually causes that?**
Anthropic points to several common factors. The billing location may be unsupported, the billing address may not match the bank's record, or a required 3D Secure (3DS) authentication may be incomplete. The payment method may also be unsupported or short of funds. Temporary technical issues and network disruptions can sometimes cause declines too.

**Can Anthropic tell me which of these it was?**
Issuing banks do not give Anthropic detailed information about the specific reason for a decline. Ask the bank that issued your card, since it may be able to tell you more.

**Can I pay by bank transfer instead?**
Anthropic accepts ACH bank transfers for API accounts on monthly invoicing. If your account is an API account on monthly invoicing, ACH is accepted in addition to cards. Otherwise, use a credit card or a debit card, which are accepted for all purchases.

**Would PayPal or Venmo work as a fallback?**
No. These are third-party payment processors, and Anthropic does not accept them. A transaction attempted with an unsupported method will likely be declined as well.

**Is it worth trying again?**
It may be. If you have access to another accepted payment method, consider completing the purchase with it. Repeating the transaction at a later time can also help when the cause was a temporary technical or network problem, because such problems may resolve on their own.